**Would a beta header fix `fallbacks` on Microsoft Foundry?**

It wouldn't, because the platform is the limit. Server-side fallback, the beta in which a refused Claude request is retried on another model, is not available on Microsoft Foundry, so drop `fallbacks` there and use client-side fallback or your own retry logic. You can recognize this case by its 400 `invalid_request_error`, which calls the platform by a different name:

```text
The `fallbacks` parameter is not supported for Azure AI Foundry requests.
```